`ANTHROPIC_API_KEY`, `ANTHROPIC_AUTH_TOKEN`, and `ANTHROPIC_BASE_URL` are environment variables that the SDK client for Claude Models on Google Cloud (Anthropic managed) ignores. The offering doesn't use API keys, and its requests carry Google OAuth 2.0 access tokens. In the Claude Console, API keys can't be created for the Anthropic organization that setup of this offering creates.